An LLM gateway, the intermediary service an organization runs between Claude Code and its model provider, offers three kinds of oversight on the traffic it carries. Its usage tracking attributes usage by developer or team, regardless of which provider serves the request. Its cost controls enforce budgets and rate limits in one place. Its audit logging records every model request for compliance. All three work with Anthropic's API or a cloud provider as the upstream.